**Whose thinking a request configures when an advisor is present**

A developer who changes the thinking configuration of a Claude API request, expecting both the executor and the advisor to follow it, will affect just one of them. The executor takes the request's `thinking` value, and the advisor doesn't. This scope holds whenever the request lists the advisor tool among its `tools`.